# Code review: team setup notes updated for Claude Code 2.1.287

A pull request revised a team's Claude Code setup for version 2.1.287 (October 1, 2026). The team runs Opus 4.7 on Bedrock. The change set two variables:

```
CLAUDE_CODE_DISABLE_1M_CONTEXT=1
CLAUDE_AX_PREPARK_MS=50
```

It also added this line to the config of one MCP (Model Context Protocol) server:

```json
"alwaysLoad": false
```

The description said: "We keep our whole-tool `Bash` allow rule, so shell writes never prompt."

**On the context variable.** Please confirm that 200K is what the team wants. The release made a 1M window the default for Opus 4.7+ and Fable on Bedrock, Vertex, Foundry and the Claude apps gateway, with no `[1m]` suffix required. This line holds the team at 200K.

**On the screen reader variable.** The value is right if the goal is the old behavior. In 2.1.287, screen reader mode stopped pausing with the cursor at the start of the line before writing new or changed lines, and `CLAUDE_AX_PREPARK_MS=50` restores that pause.

**On `alwaysLoad`.** Note the scope. The release changed `alwaysLoad: false` to defer all of the server's tools behind tool search.

**On the description.** "Never prompt" is wrong. Version 2.1.287 made whole-tool `Bash` allow rules, and hooks that allow a call, prompt for shell writes to files that the file tools refuse outright, namely the Anthropic profile store and the host credentials file. Please correct the sentence.